# How to Check Data Handling on a Claude Enterprise Plan for a Legal Team

These steps cover what Anthropic sees when a law firm or legal department works on the Claude Enterprise plan, as described in June 2026.

**1. Confirm that the work runs under commercial terms.** Under Anthropic's commercial terms, customer content is by default not used to train Anthropic's models. That default covers the Team and Enterprise plans, the Claude Platform and the API.

**2. Have the right person set retention.** On Enterprise, the retention period applies to the whole organization. A Primary Owner or an Owner can set it, so identify who holds those roles.

**3. Learn how human review works before describing it to colleagues.** Retained data passes through automated safety systems, which process it for potential harm only. A human reviewer can reach content only if the automated system has flagged it. When the flag concerns potential serious harm, the review has these limits:

- The reviewers are a small, designated set of safeguards personnel.
- They are under contractual confidentiality.
- Their access is scoped to need-to-know.
- Regulated data categories require two-person approval.

**4. Find out whether the organization has Access Transparency.** Anthropic writes every human read to a tamper-proof log entry. Customers with Access Transparency can retrieve those entries, which lets them verify the review practices in step 3.

**5. Word internal descriptions accurately.** "No human can ever see our content" overstates the position. An accurate version says that content is not used for training by default, that human review is a very narrow exception limited to flagged content, and that each human read is logged.

Whether this setup meets a firm's confidentiality, privilege or regulatory obligations is a question for its own counsel.